Fifty short test prompts make up the benchmark at a video editing software company: format a timestamp, summarize a changelog, fix a typo in a string. Claude Fable 5 passes them, and the developer concludes that little has changed.

Passing is expected, since Claude Fable 5 performs reliably on straightforward tasks. The trouble is what the benchmark leaves unmeasured. Testing this model only on simpler workloads tends to undersell its capability range.

The teams seeing the best outcomes from Claude Fable 5 apply it to their hardest unsolved problems. For this company, that means adding the work nobody has cracked, for instance the audio sync bug that has stayed open for a year or the stalled rewrite of the export engine, and judging the model on those results as well.